Claude Desktop on 3P (Claude Desktop on a third-party provider, with inference routed through a provider the organization configures) runs only in the desktop app. The supported systems are macOS and Windows, and Linux is in beta. It has no mobile app and no claude.ai web app. Users also can't share chats or projects with each other, which is a point to check before an organization moves from Claude Enterprise.